**Twenty years of Bash muscle memory here. How do I get the Claude Code prompt to edit words the way my shell does?**

Use `keybindingFlavor: "readline"`. Claude Code 2.1.238 added the `keybindingFlavor` setting, and its `"readline"` value makes Ctrl+W in the prompt delete back to the previous whitespace, as in Bash. The default value, `"classic"`, was left unchanged, so you have to opt in.

Version 2.1.239 extended `"readline"` to match Bash for word keys as well. Alt+F and Ctrl/Option+→ stop at the end of the word. Alt+D deletes to the end of the word, and Ctrl+Y pastes that text back. Punctuation counts as a word separator.